`subagent_type` and `subagent_retry` are optional fields on the TypeScript Agent SDK's `tool_progress` messages for the Agent tool, excluding heartbeats (messages with `heartbeat: true`). `subagent_type` names the type of subagent that is running, for example `general-purpose`. `subagent_retry` appears while that subagent waits out a backoff after an API error, such as a rate limit or overload, and Claude Code sends one message per retry attempt. Both fields require Agent SDK v0.3.214 or later.

```typescript
subagent_type?: string;
subagent_retry?: {
  agent_id: string;
  attempt: number;
  max_retries: number;
  retry_delay_ms: number;
  error_status: number | null;
  error_category: string;
};
```